`age`, the encryption tool that writes the database backup before an upgrade of self-hosted Claude Managed Agents, overwrites existing files. The name passed to its `-o` option, such as `cma_server-<old-version>.dump.age` with the old release's number filled in, must therefore be unused. A second pitfall concerns errors: if the backup commands report any error at all, the resulting file isn't usable. Fix the cause and repeat the backup before continuing with the upgrade. You can test the backup to confirm that it loads.